# Who decides what: executor, server and application

Responsibility for an advisor call is split three ways. The advisor tool is a beta feature of the Claude Messages API (header `advisor-tool-2026-03-01`) in which an executor model pauses its work to get a plan or correction from an advisor model.

**The executor chooses the moment.** It emits a `server_tool_use` block named `advisor`, and an `advisor_tool_result` block follows in the assistant's `content`:

```json
{"type": "server_tool_use", "id": "srvtoolu_abc123", "name": "advisor", "input": {}}
```

That `input` is `{}` on every call, which leaves the executor no argument in which to pass a question.

**The server chooses the context.** It assembles the advisor's view from the transcript.

**The application chooses whether to cache.** Prompt caching of the advisor's own transcript, across advisor calls in one conversation, is off while `caching` is `null`, its default. Either of these values in the tool definition turns it on:

```json
{"type": "ephemeral", "ttl": "5m"}
```

```json
{"type": "ephemeral", "ttl": "1h"}
```

**The server chooses where the cache boundaries fall.** Whereas `cache_control` on a content block sets a breakpoint, `caching` is purely a switch.

**The application preserves the results.** With `claude-opus-4-8` advising, the advice is readable in `content.text`:

```json
{"type": "advisor_tool_result", "tool_use_id": "srvtoolu_abc123",
 "content": {"type": "advisor_result", "text": "..."}}
```

Being able to read the text does not permit changing it. The block is sent back unmodified in later requests, exactly as the encrypted `advisor_redacted_result` variant is.